Agentic systems, the AI agents that carry out development tasks autonomously, are contrasted with traditional development automation in Anthropic's article on the key benefits of agentic coding. Traditional automation requires predetermined scripts with every step mapped in advance, and those scripts break when assumptions change. The article says agentic systems instead assess tasks dynamically, choose appropriate tools based on context, evaluate results and adjust their strategy when an initial approach fails.